The Compliance API's Activity Feed does not record the session deletions that follow the deletion of a scheduled task. When a user in a Claude Enterprise organization deletes a task, the sessions that its runs started are deleted along with it, and the feed contains no record that those sessions were removed.